The NumbersGame plugin for Claude covers five kinds of bookkeeping work, according to its listing in the Claude plugin marketplace. They are month-end close, book reviews, bank feed coding, reconciliations and client reports. The listing gives these five tasks as the content of the plugin's QuickBooks Online and Xero bookkeeping inside Claude.